**I revoked by user profile on Claude Platform OAuth with a well-formed request and still got `invalid_request`. Can I assume nothing was changed?**

No. Besides bad parameters, the revocation endpoint of Claude Platform OAuth (beta) returns `invalid_request` when the user profile has more connections than one request can handle. A `user_profile_id` request targets all of your app's connections on that profile, and in this case it might have ended some of them before refusing.

Finish the job one connection at a time. Send a request to `https://auth.claude.com/v1/oauth/revoke` for each remaining connection, with its `connection_id` (an `ocon_` ID such as `ocon_01HV9Z`) and your client authentication parameters. Leave `user_profile_id` out of those requests, since only one identifier is accepted per call.